**Keeping /memories organized (Claude API memory tool)**

The `/memories` directory is where an agent using the Claude API memory tool (`memory_20250818`) stores files that persist between sessions. If you observe the model creating cluttered files there, try adding this instruction to the prompt:

```text
when editing your memory folder, always try to keep its content up-to-date, coherent and organized. You can rename or delete files that are no longer relevant. Do not create new files unless necessary.
```

The instruction is meant to stop the directory from accumulating half-overlapping notes as sessions go by.